# Guard rails in the Claude apps gateway Terraform module for AWS

The `anthropics/claude-code` repository includes a Terraform module, at `examples/gateway/aws/terraform`, that deploys the Claude apps gateway on ECS Fargate. It is offered as a working example rather than a supported production deployment. Its README describes guard rails tuned so that accidental deletion is hard while tearing down a greenfield deployment stays easy.

**Deletion.** One variable, `deletion_protection`, covers the RDS for PostgreSQL database and the Application Load Balancer (ALB). It defaults to `true`, which blocks accidental deletion of either resource. An operator who intends to run `terraform destroy` sets it to `false`. The variable has a second effect on the database: it controls the RDS setting `skip_final_snapshot`, so an instance that is protected always leaves a final snapshot.

**Images.** The gateway's container image lives in an ECR repository whose tags are immutable and scanned on push. A tag that has been deployed can never be silently re-pointed at different bytes. For production, the README advises one more step, which is to restrict push rights on the repository to the CI or image-promotion pipeline instead of operator credentials.

**Permissions.** The module creates two IAM roles with least-privilege documents. The task role may invoke Bedrock on the Anthropic model ARNs. The execution role holds `secretsmanager:GetSecretValue` on exactly the three secrets that the module creates, named by ARN, together with the AWS-managed ECS execution policy. The inline policies are scoped to these two roles, so nothing else in the account is touched.